**`egress.mode` decides the list of startup tests**

`egress.mode`, set in `cma-values.yaml`, controls what self-hosted Claude Managed Agents sandboxes on Kubernetes can reach, and it also selects what each sandbox tests before starting. A successful connection to any tested address stops the sandbox.

| Tested destination | `closed` | `gateway` | `publicInternet` |
| --- | --- | --- | --- |
| Cluster's API Service | Yes | Yes | Yes |
| Cloud metadata services | Yes | Yes | Yes |
| Internet addresses | Yes | Yes | No |
| Node and cloud DNS addresses | Yes | Yes | No |
| Cluster DNS (servers in the pod's `/etc/resolv.conf`, TCP 53) | Yes | No | No |